**When a subdirectory's `.claude/` content fails to load after `/add-dir`**

If Claude Code can't work out where a subdirectory really lives once symlinks are resolved, `/add-dir` loads nothing from it: no skills, no commands, no agents. Your access to the files stays the same as before. The sign of this failure is a message of the form `<dir> couldn't be resolved to a real location, so its skills, commands, and agents weren't loaded`. Confirm that the path points to an actual directory within the working directory and repeat the `/add-dir` command.